**When to declare `wait_20261101`**

The wait tool of the Claude beta Messages API (`type: "wait_20261101"`, `name: "wait"`) lets the model pause until a running tool call has a result. It is best declared in the very first request of a conversation, because the `tools` list then stays the same throughout. Declaring it becomes mandatory at a specific point: any request whose `messages` contain a `tool_result` with a `status` of `running`, or a later result for that same call, must include it.

```json
{"tools": [{"type": "wait_20261101", "name": "wait"}]}
```